Converting a live workspace differs from starting fresh when a company offers Enterprise Frontier Safeguards (EFS) on Claude Platform. Where traffic is flowing, Access Transparency, the record of Anthropic personnel access to covered data, can leave some requests uncovered for their entire retention. The setup path differs too. Any workspace that already exists skips the new-workspace steps and follows the procedure named Existing workspaces and Legacy ZDR, where ZDR stands for Zero Data Retention.